Building a scheduling assistant for a chain of dance studios, a developer treats each answer to Claude's data request as a standalone reply and plans to post only the query rows.

The assistant uses programmatic tool calling on the Claude API, where Claude Opus 5.6 writes code that calls your tools inside a code execution container (tool version `code_execution_20260120` or later). When that code needs data, the API pauses with a `tool_use` block. Resuming takes a new Messages request carrying the whole conversation, in this order:

1. The user's original message.
2. The assistant message from the paused response, with its `text`, `server_tool_use` and `tool_use` blocks, keeping the `caller` field.
3. A new user message holding the `tool_result`.

The same request also needs the paused response's `container` ID and the original `tools` array.